After configuring a new workspace, the developer of a real-estate listing generator finds two profiles where there used to be one. The older profile was approved for the entire product. The newer one appeared during setup, and he assumes the fresh ID should replace the old.

He should stay with the older one. His product uses the whole-application path of Enterprise Frontier Safeguards (EFS) on Claude Platform, open to builders who answer No to the question about end users and hold the key and bucket. This path calls for one user profile that is approved for the whole application. A profile that already carries that approval remains the one to use, even if setup creates another. The listing generator keeps sending the older profile's ID in the `anthropic-user-profile-id` header.